**How does `ant apply` decide which lockfile to read, and can I point it at a specific one? We deploy Claude agents to two organizations from one repo.**

By default the `ant` CLI searches upward from the current directory for the lockfile, the file that records the IDs of the Claude API resources it manages along with their organization and workspace. Pass `--lock-file <path>` to skip the search and use the file you name:

```bash
ant apply --lock-file locks/org-a.json .
ant apply --lock-file locks/org-b.json .
```

Keep one lockfile for each organization or workspace, and run each command with credentials for the matching one. `ant apply` refuses a lockfile whose organization or workspace doesn't match your credentials.